**Q: We're not planning a separate consent form for screening. So participants have to sign the main study consent before we screen them, right?**

Correct, according to the NIH/FDA clinical protocol template in the clinical-trial-protocol skill of Anthropic's anthropics/healthcare repository. Section 10.1.1, Informed Consent Process, asks the protocol to state whether a separate screening consent will be used. It then sets the rule for your situation: "If a separate screening consent will not be used, the study consent must be signed prior to conducting study screening procedures." Your protocol should say that no separate screening consent is planned, and the signature on the study consent has to come before screening procedures start.